The example `_log.yaml` row in the `/matter-intake` skill of Anthropic's litigation-legal plugin (claude-for-legal repository) is filled with sample data and shows what a matter's log entry contains. Its top-level fields, in order, are `id`, `name`, `type`, `role`, `counterparty`, `jurisdiction`, `status`, `stage`, `source`, `outside_counsel`, `conflicts`, `risk`, `materiality`, `exposure_range`, `internal_owners`, `legal_hold`, `related_matters`, `opened`, `next_deadline`, `last_updated` and `path`. The `id` is the matter's slug, its short lowercase hyphenated name, and `path` is its folder, `matters/[slug]/`. The sample begins:

```yaml
- id: acme-v-us-2026
  name: "Acme Corp v. Company"
  type: contract
  role: defendant
```